**How work reaches a subagent in Claude Code**

Subagents are specialized assistants to which Claude Code hands particular kinds of tasks. Delegation can be automatic or explicit.

Automatic delegation draws on three inputs: the task as described in your request, the `description` field in each subagent's configuration, and the current context. An author who wants a subagent picked up without being asked can put a phrase like "use proactively" in its description.

Descriptions should stay brief. Once the combined descriptions of your subagents pass 15,000 tokens, Claude Code displays a warning at startup. The warning removes nothing, because every subagent is still loaded.

Delegation can be measured when the subagent ships in a plugin. The command `claude plugin eval` takes realistic prompts, runs each one with the plugin and again without it, and scores the results. This shows how reliably Claude delegates across many prompts, which replaces checking them one at a time.

When automatic delegation isn't enough, three explicit patterns are available, rising from a one-off suggestion to a session-wide default:

1. **Natural language.** You name the subagent in your prompt, with no special syntax, as in "Use the test-runner subagent to fix failing tests". Claude still decides whether to delegate, and it typically does.
2. **@-mention.** This tells Claude to run the subagent for one task.
3. **Session-wide.** The `--agent` flag or the `agent` setting makes the whole session run as that subagent.